**Validating a skills-only plugin that has no plugin.json**

A skills-only marketplace entry marked `strict:false` may ship without a `plugin.json`. Instead of failing for the missing file, CI generates a minimal manifest with the system tool `jq -n`, places it in the isolated directory holding the clone, and validates that. Generating it involves neither reading nor running anything from the cloned repository, and the directory is thrown away once validation ends. This behavior belongs to step 30, external plugin validation, in the `validate-plugins` GitHub action for Claude plugin marketplaces in anthropics/claude-plugins-community.